Security posture sample detection rules are starting points from Anthropic for alerting on changes in an organization's Security posture on Claude Platform. They are built on activities that the Compliance API Activity Feed records. Two things come first: the Compliance API has to be enabled, and your security information and event management (SIEM) system has to store the activities, since the rules assume it does. They cover accepted risks, controls attested as Failed, unexpected editors, bursts of changes, and attestations that end automatically.